**Which skill-related requests need a beta header**

Defining a custom skill and attaching it to an agent involve two APIs with different release status. Requests that manage skill definitions go to the Skills API, which has left beta and requires no beta header. Creating the agent belongs to Claude Managed Agents, and that request uses the beta header `managed-agents-2026-04-01`.